**Worked example: one expensive week of leads**

Anthropic's Small Business plugin, published in the GitHub repository anthropics/knowledge-work-plugins, includes an ad-manager skill whose `gotchas.md` file lists failure modes that waste an owner's ad budget. One entry, "reading two weeks as a trend," works through a week in which cost per lead (ad spend divided by the number of leads it produced) rose sharply. The figures are illustrative.

The file first shows the response it considers wrong:

```
Cost per lead jumped from USD 54 to USD 89 this week. Pause the campaign.
```

Here a single week's number leads straight to a pause. The skill counts that as a mistake. Its stated reasoning is that small accounts swing hard from week to week, and that reacting to normal variance destroys the ad platform's learning and makes results worse.

The preferred response reads:

```
Cost per lead was USD 89 this week against a USD 54 average — but that's 6 leads on
a rainy week, which is inside normal swing for this account. Nothing to do
yet. If it stays above USD 70 for three straight weeks, that's real and we act.
```

This version sets the week beside the account's average, points out that only 6 leads were involved and that the week was rainy, labels the result as normal swing for this account, and holds off on any change. It also names, ahead of time, the condition that would justify acting: cost per lead above a stated level for three consecutive weeks. The USD 70 level is a sample figure for the account in the example and is not a rule for every advertiser.